**The four entries in `programs.efs.features`**

`programs.efs.features`, part of a customer's user profile on Claude Platform, lists four Enterprise Frontier Safeguards (EFS) features. Each one lets the customer's traffic use something specific:

* `data_retention_exemption`: models that normally require data retention
* `cmek`: an encryption key that the platform offering EFS or the customer holds
* `storage`: a bucket that the platform offering EFS or the customer holds
* `human_review_exemption`: a workspace with Anthropic Human Review turned off